A product owner has inherited a package of Claude instructions from a departed colleague and wants to improve it. Since it already exists, he is tempted to start editing right away.

Step 1 of the process in the skill-creator skill, from Anthropic's financial-services GitHub repository, comes before that. To create an effective skill (a package that extends Claude's capabilities), the builder must clearly understand concrete examples of how it will be used. The examples can come directly from users, or they can be generated and then validated with user feedback.

The guide allows skipping this step only when the skill's usage patterns are already clearly understood, and it says the step remains valuable even with an existing skill. The owner can't yet describe how people use this one, so he collects examples first. The step concludes once there is a clear sense of the functionality the skill should support.